# How to run Claude Code on Amazon Bedrock with an AWS SSO profile

An SSO profile gives Claude Code temporary AWS credentials through IAM Identity Center. Follow these steps if IAM Identity Center is how you access your AWS account.

**1. Create the profile, if you have none.** Collect your SSO start URL and SSO region first. Ask your AWS administrator, or look under **Access keys** in your AWS access portal. Then run this command and answer its prompts:

```bash
aws configure sso
```

**2. Sign in and select the profile.** Substitute your profile's name for `your-profile-name`. In Bash or Zsh:

```bash
aws sso login --profile=your-profile-name

export AWS_PROFILE=your-profile-name
```

In PowerShell the login command is the same, and the variable is set with `$env:AWS_PROFILE = "your-profile-name"`.

**3. Keep `sso_region` pointed at IAM Identity Center.** Two regions are involved, and they can differ. The profile's `sso_region` names the IAM Identity Center region, which is where Claude Code asks for role credentials. It does not have to equal the region in which you run Amazon Bedrock.

**What to expect afterward.** Claude Code does not contact IAM Identity Center before every request. It resolves the AWS default credential provider chain once, holds the result in memory, and reuses it until five minutes before the credentials expire. Credentials that carry no expiration are reused for one hour. For an SSO-backed profile, this works out to roughly one request to IAM Identity Center per credential lifetime.